A convenience alias is a short name that the Claude API accepts for the Claude 4.5 models alongside their dated IDs. `claude-haiku-4-5` is an example, and it points to the most recent dated snapshot for its minor version. Aliases sit outside the pinning guarantee. The promise that the underlying model remains constant for the lifetime of an ID covers model IDs such as `claude-haiku-4-5-20251001`, and it does not cover the alias.